The `investigation-add` skill in Anthropic's employment-legal plugin (the Employment Counsel plugin in the GitHub repository anthropics/claude-for-legal) states when it applies: "Use when new evidence, interview notes, or document productions come in for an open investigation." It is intended for an investigation that is already open, and its job at that point is to add the incoming material to the investigation log.